# Design note: treat the Terraform-built bucket as fixed

With customer-owned storage in Enterprise Frontier Safeguards (beta), the file `customer-bucket-setup-gcs.tf` creates a Google Cloud Storage bucket for Sealed Safety Data, an `HSM` Cloud KMS key that encrypts it, custom roles, and grants to Anthropic's accounts. Altering any of what it built can lose data or end Anthropic's access. Our operating rules follow from that.

**Bucket settings.** Versioning stays on. Nobody adds a lifecycle rule that deletes objects. These features stay off: soft delete, retention policies, object retention, a default hold, and Requester Pays. The file's rules, roles, grants, and labels are neither edited nor removed.

**Encryption.** The bucket keeps its default key. The key and each of its versions stay enabled and are never destroyed, and the key's grant to Cloud Storage stays in place. Otherwise the objects would become unreadable.

**Contents.** The folder named after our Anthropic organization ID is off limits for changing, moving, deleting, or adding objects. One exception exists: our team's response files, which belong under `review-responses/` inside that folder.

**Terraform practice.** `prevent_destroy` remains in the file. We don't run `terraform taint` on a grant, and we don't target a grant with `terraform apply -replace=...`.

**Records.** We preserve the entire Terraform folder together with the apply command that was used. The Claude Console stops showing that command once the setup test passes, or, in an Admin API setup, once the bucket is activated, so it has to be copied before then.